A session budget in Claude Managed Agents (beta) can shrink from tokens that the agent's own model didn't process. When the primary thread asks another model for guidance, those tokens are charged to the budget at that model's list price, and they are included in the session's usage totals. To see them separately, read the usage of the advisor thread, where advisor consultations are recorded. Amazon Bedrock doesn't support advisor models.